Mei, a QA lead, asked Claude Code for a browser page comparing forty before-and-after screenshots of a redesigned checkout. The publish failed because the page was too big.

She was creating a Claude Code artifact, an interactive page published from a session to claude.ai, and artifacts have a size ceiling. The rendered page must be 23 MiB or smaller. A lower threshold depends on version: a page over 16 MiB requires Claude Code v2.1.348 or later. Large embedded images are the usual cause when a publish fails for size, which matches Mei's screenshots.

If her page lands between 16 and 23 MiB and her Claude Code is older than v2.1.348, updating meets the size requirement. Above 23 MiB, no version accepts the page, so she should ask Claude to embed fewer or smaller images.